A synced local copy is what a self-hosted Claude Managed Agents sandbox holds for each attached memory store, in place of a live mount. Memory stores are a public beta feature: collections of text documents that persist across sessions. The agent writes to its local copy, and the SDK worker `EnvironmentWorker` reconciles that copy with the store on an interval. Two consequences follow. Other sessions see a write only after a sync has happened, and a conflict between the local copy and the store is resolved in favor of the store.